Walking the file tree of an MCP-served skill happens one level per call. Listing `skill://pdf-processing/templates` shows `invoice.md`, `purchase-order.md` and a `regional` child with `mimeType: "inode/directory"`, but nothing inside `regional`. To see those files, the client sends a second request for `skill://pdf-processing/templates/regional`. A folder with no contents comes back as an empty `resources` array. This non-recursive listing of every direct child is how SEP-2640, the Final Model Context Protocol Skills Extension proposal created 2026-04-23, specifies `resources/directory/read`.